Creation time decides how far a key reaches in a linked Claude Console organization with Enterprise Frontier Safeguards. A key made before the Compliance API turned on for that organization alone can cover every organization under the parent, whereas a new Console Admin API key created there is restricted to that one organization. Creating the new key and resending is therefore the fix when the Compliance API rejects the earlier key. The rejection is a 400 `invalid_request_error` whose `error.details.error_code` is `api_key_not_restricted_to_organization`.